Adding streaming to a Python tool loop on the Messages API doesn't require rewriting the code that handles Claude's responses. That code expects the finished object that `client.messages.create(...)` used to provide, and a stream from `client.messages.stream(...)` can supply an object of the same kind after its last event. The call that produces it, made when the stream ends, is:

```python
stream.get_final_message()
```